# What Claude Approvals does

Claude Approvals is a check on GitHub pull requests that reports whose approval is still missing. Its instructions come from a policy, which is a file committed to the repository. A policy can set how many people have to approve a change to a given path, and it can set where Claude is allowed to approve. The permission prompts that appear inside a Claude Code session are a separate subject from Approvals.

## How a pull request is evaluated

Approvals takes three steps for each pull request that it evaluates:

1. It reads the policy on the default branch.
2. It finds the rules that apply and takes the strictest.
3. It counts approvals.

The result appears on the pull request as a check and as a comment that gives the reasons. An approving review appears as well when the policy permits one.

## Why teams use it

Approvals lets the amount of human review match the change, with more approvers on risky work and fewer on routine work. A team could require two people for billing code and only one person for test fixtures once Code Review, the Claude Ship agent that reviews pull requests, passes.

## Who can use it

Approvals is part of Claude Ship and is in public beta for Claude organizations on Team and Enterprise plans. It works on github.com, which includes GitHub Enterprise Cloud. It is unavailable when Zero Data Retention is enabled, when the HIPAA configuration is applied, or when customer-managed encryption keys (CMEK) are in use. Organizations with FERPA or Access Transparency settings can't start it.